One night versus hundreds of hours is the comparison Anthropic sales leader Travis Bryant draws for his largest Claude Cowork project. The larger figure comes from his earlier companies and roles, where RevOps, FP&A and marketing shared this kind of work. Its purpose is to give every account a score each fiscal year so that the assigned account executive can decide what to prioritize in the territory. Bryant applied it to Anthropic's entire mid-market segment, and he calls it account propensity scoring.